The `marketplace_` prefix determines which error the Claude Enterprise Plugins API gives for a bad `marketplace_id`. An ID without the prefix is rejected with `400`. An ID with the prefix, shaped like `marketplace_01Lp8uM5qS1yG6tV3aW4kQ7r`, returns `404` if it does not resolve to a marketplace. It also returns `404` if the marketplace belongs to another organization.